With nothing more than a stored agent ID, a PHP cleanup script can archive an agent in Claude Managed Agents and report the time it happened. No version or other argument is passed. The script hands the ID to `$client->beta->agents->archive()` from the Anthropic PHP SDK, version 1.0.0 or later, then reads `archivedAt` on the response.

```php
$response = $client->beta->agents->archive($agentId);
$when = $response->archivedAt->format(DateTimeInterface::ATOM);
echo "Agent {$agentId} archived {$when}\n";
```